# Outcomes in Claude Managed Agents: a second agent that checks the work

An agent's output can look finished and still be flawed. A cited research brief may arrive neatly footnoted while one topic is barely covered, a quotation has drifted from the page it came from, or a citation points to a press release where the original filing was needed. Finding these problems normally takes a manual review loop: a person reads the output, notices what is off, and prompts again. Most of what gets said in those rounds could have been written down before the agent began.

Outcomes, a feature of the Claude Managed Agents beta, takes over that loop. It adds a second agent to the session, called the grader, which does nothing except check. You supply a rubric, a written statement of what "done" looks like and how to verify it, and the platform provisions the grader in a context window of its own. The agent that produces the deliverable is called the writer.

The cycle runs as follows:

1. The writer completes a turn and leaves an artifact, such as a file.
2. The platform starts a fresh, stateless grader that has the same model and the same tools as the writer.
3. The grader reads the artifact against the rubric. It has no view of the writer's reasoning and does not know which shortcuts were taken.
4. The grader either passes the artifact or returns a list of gaps, criterion by criterion.
5. When any criterion fails, the grader's explanation goes directly to the writer, which revises.

The loop repeats until the artifact passes or until it reaches a cap that you set.